**Troubleshooting checklist: the worker quits and no tools run**

No tool calls happen and the worker process ends with an error: in a per-session self-hosted sandbox for Claude Managed Agents (beta), two checks cover this symptom when the message mentions the environment key.

1. Is the work item's secret, the credential issued for that session, actually arriving in the sandbox? A worker with neither a usable secret nor a key exits this way.
2. Is the worker new enough to run on the secret by itself? Older workers fail identically.

Leave the environment key out regardless, since it opens all sessions in the environment.